`memory_path_conflict_error` and `memory_precondition_failed_error` share HTTP status `409` in the memories API of Claude Managed Agents (beta), where a memory is a text document in a persistent store. They report different problems. The first comes from CreateMemory and says that the requested `path` is already in use. The second comes from UpdateMemory and says that the `content_sha256` value in the request's `precondition` did not match the memory.